**`agent_id` and `agent_type` in Claude Code hook input**

`agent_id` and `agent_type` are fields in the JSON that Claude Code passes to hooks, the handlers it runs automatically at lifecycle events. They tell your script which agent a hook fired in. `agent_id` is the unique identifier of the subagent or in-process teammate. `agent_type` is the agent's name, for example `"Explore"` or `"security-reviewer"`, and it is present when the session uses `--agent` or the hook fires inside a subagent.

```json
{ "agent_type": "Explore" }
```